Suppose service packages sold USD 500 and widget bundles sold USD 2000. Revenue alone says to push widgets. With margins applied, the gap narrows: services at a 70% margin yield USD 350 in profit, and widgets at a 20% margin yield USD 400. Anthropic's Small Business plugin uses this illustration in its content-strategy skill, which has Claude ask "Which brings in the most profit per unit?" The skill's reasoning is that a low-volume, high-margin offering like consulting might be far more profitable than a cheap commodity product, and that chasing volume puts busy-work ahead of profit.